# How to Get More Than 128K Output Tokens from Claude Sonnet 4.6

A synchronous Messages API request to Claude Sonnet 4.6 is limited to 128K output tokens. A beta feature of the Message Batches API lifts that ceiling to 300K.

1. **Confirm that the limit is on output.** The context window of Claude Sonnet 4.6 is 1M tokens, a separate figure from max output. The model reads text and images, and what it writes is text.

2. **Size the material in tokens.** Word counts convert differently depending on the tokenizer, the component that splits text into tokens. The current tokenizer arrived with Claude Opus 4.7 and fits roughly 555k words, or 2.5M Unicode characters, into 1M tokens. Models before it fit about 750k words into the same count.

3. **Send the work through the Message Batches API.** The 300K limit applies to batch requests, while synchronous calls stay at 128K.

4. **Include the beta header.** Its value is:

```
output-300k-2026-03-24
```

5. **Check the model against the supported list.** The header works with Claude Sonnet 4.6, Sonnet 5, Sonnet 5.5, Haiku 5.5, Opus 4.6, Opus 4.7, Opus 4.8, Opus 5 and Opus 5.5.

6. **Estimate the cost.** Claude Sonnet 4.6 lists at $3 per million input tokens and $15 per million output tokens, and the Batch API halves both, to $1.50 and $7.50. A full 300K-token response therefore costs 0.3 × $7.50 = $2.25 in output charges.